Amara is organizing a conference at a company on Claude's Enterprise plan and wants Claude to compare venues online. She'd like to see which sites it intends to visit before it opens any of them.

Her organization's owner hasn't enabled Cowork in the cloud yet, so her Claude in Chrome side panel uses the classic experience. With "Manually approve" selected in the drop-down menu on the chat input, Claude turns her prompt into a plan. The plan lists the websites she is allowing Claude to access and the approach it will follow.

If it looks right, she clicks "Approve plan" and Claude starts. If a venue site is missing, she clicks "Make changes," which rejects the current proposal, and then prompts Claude again with the correction. This up-front plan belongs to the classic side panel; the Cowork side panel doesn't create one.